**Worked example: tracing the imports of a shopping agent host**

A developer new to anthropics/commerce-agents can learn the layout by asking where each name in a minimal host comes from.

```python
from pathlib import Path

from commerce_common.streaming import to_sse
from shopping_agent import ShoppingAgentConfig, ShoppingSessionContext, ShoppingSessionState
from shopping_agent_runtime import ShoppingAgent
```

`ShoppingAgent` comes from `shopping_agent_runtime`, the package in `shopping-agent/runtime-messages-api` that implements the turn loop on the Messages API. The class sits in `orchestrator.py` with its constructor, `stream_turn` and `update_memory`. The constructor accepts `backend` (the deployment's `StorefrontBackend`), `skills_dir` (for example `Path("shopping-agent/skills")`) and `config` (for example `ShoppingAgentConfig(brand_name="Your Store")`). It optionally accepts `memory_store`, a `commerce_common.memory.MemoryStore`, and `client`, which `docs/deployment.md` describes.

The config and session types come from `shopping_agent`. The host keeps a `ShoppingSessionState` for each session, since provenance and cart state are held there. The function `to_sse` comes from `commerce_common.streaming` and wraps each event before it is sent.

```python
state = ShoppingSessionState()
session = ShoppingSessionContext(session_id=sid, user_id=uid)
async for event in agent.stream_turn(messages, session, state):
    send(to_sse(event))
await agent.update_memory(messages, session)
```

The final call comes after the reply, and its extraction runs on `memory_model`.

A developer looking for the gates (fencing, provenance, caps, memory validation) finds them in `shopping_agent` and `commerce_common`, outside the runtime package, with a list in `docs/safety.md`. For complete hosts, the four example APIs are applications built around `ShoppingAgent` (`examples/demo_common/storefront.py`).